**Keeping a homework tutor on the course material**

An education company's tutoring agent should work from the lesson files in its workspace. Because the built-in tools are all on by default, it can also search the web and download pages, which the teachers don't want for this course.

Claude Managed Agents (beta) lets the developer turn off any built-in tool by setting `enabled: false` in that tool's `configs` entry. The `configs` array lives inside the toolset entry of the agent's `tools`. This JSON removes both web tools:

```json
{
  "type": "agent_toolset_20260401",
  "configs": [
    { "name": "web_fetch", "enabled": false },
    { "name": "web_search", "enabled": false }
  ]
}
```

`web_fetch` retrieves content from a URL and `web_search` searches the web. The other six tools, `bash`, `read`, `write`, `edit`, `glob` and `grep`, stay enabled for the tutor.